A coffee roaster's subscription assistant runs on Claude, and its developer is writing out the expiry rules for a hand-built Amazon S3 bucket. She plans to leave out one rule that looks redundant and add her usual one that clears old objects.

Either change would be caught. This bucket is customer-owned storage for Enterprise Frontier Safeguards (EFS), a beta offering, and holds the workspace's Sealed Safety Data. When it's created with your own tooling, its lifecycle rules are copied from the CloudFormation template available in the Claude Console's **Connect storage** dialog, and no other lifecycle rule is added.

**Test setup**, the check in that dialog, fails in two cases here: one of the template's required lifecycle rules is missing, or the bucket has another rule that expires objects. She restores the rule she dropped, removes her own, and keeps the list identical to the template's.